**Q: I'm getting a 400 when I set a customer's own bucket on their profile with the data controls API. What could I be missing?**

Check two preconditions. With Enterprise Frontier Safeguards (EFS, in beta) on Claude Models on Google Cloud (Google managed), a platform uses the beta data controls API to set an end customer's own key or bucket on that customer's user profile. Before the call can succeed, the end customer has to prove that they own the Google Cloud project holding the key or bucket, and Anthropic has to approve the end customer.

Until both have happened, setting the key or bucket returns a 400 error. If you haven't yet asked your account team for the full steps, do that first.